A large language model (LLM) that answers from retrieved documents might do better when it has both a short overview and the complete details of each chunk. A summary provides the first, and the chunk's full text provides the second. That reasoning, stated as a possible gain in accuracy and relevance rather than a certainty, is why the Claude Cookbook's July 2, 2024 guide to RAG (retrieval augmented generation) includes summaries during embedding and again during retrieval in its Level 2 summary-indexing design.